On Monday morning, a mobile developer named Aylin tries to start a Claude Code cloud session the way she always has and gets "Your organization doesn't allow sessions in this environment". A teammate sees a similar line: "Environments are managed by your organization".

Either message can mean that an Owner of their Team or Enterprise organization turned off personal environments, the Anthropic-hosted environments that belong to one person, such as **Default**.

The fix is to pick a shared environment (one an Owner offers to all members) or a self-hosted environment instead. Aylin should do this for new sessions, and also for her scheduled tasks and projects. For sessions she launches from the terminal, she runs this command in the Claude Code CLI:

```
/remote-env
```

It opens a picker of existing environments and saves her choice as the default for cloud sessions created from the CLI.